**Q: My polling loop for a Claude message batch waits for the status to become "completed". Is that the right value to check?**

Check for `"ended"` instead. In the Claude Cookbook's Message Batches API tutorial (October 8, 2024), a batch's `processing_status` reads `'in_progress'` while its requests are being processed and switches to `'ended'` when processing is finished. With the Anthropic Python SDK's beta methods, where `batch_id` is the ID returned at creation, the loop looks like this:

```python
import time
import anthropic

client = anthropic.Anthropic()
while True:
    batch = client.beta.messages.batches.retrieve(batch_id)
    if batch.processing_status == "ended":
        break
    time.sleep(5)
```

The `'ended'` status describes the batch as a whole. Each request has its own result type, and the tutorial handles `succeeded`, `errored`, `canceled` and `expired`.